An OIDC connection in Claude for Government takes effect immediately for all users once an administrator enters the identity provider's details and selects Connect, and the person who set it up is not exempt. Because your own next sign-in goes through the new connection, confirm that it works while you are still signed in. The Single sign-on step of the setup wizard provides Test sign-in for this.